`extend/_template/` is the starter directory for new breakouts in anthropics/agent-sdk-workshop, the repo of hands-on workshop materials for the Python Claude Agent SDK. A breakout is an exercise in which attendees assemble pre-built tools and sub-agents into an agent for one use case. A maintainer who wants another breakout copies the template into the breakouts folder under a new name:

```bash
cp -r extend/_template 02-breakouts/your-name
```

Here `your-name` stands for the name of the new breakout. This copy is the first of six steps, and mock data, configuration, an edge case, a README and a table entry follow it.